Across the top of an incoming letter, the sender has stamped a line calling it a settlement communication, yet the body reads as a list of threats. Farid, counsel at a property management company, wonders whether the stamp alone makes it protected.

The triage template of `/demand-received`, a skill in the litigation-legal plugin of Anthropic's claude-for-legal repository, has a field called "Settlement-communication framing" for this question. It takes one of four values: labeled, substantively, neither or ambiguous. The skill has Claude capture both the label, if any, and a first-pass read of whether the substance is in fact a compromise discussion. The note beside the field says protection turns on conduct and context, not the label. It also carries an `[SME VERIFY]` flag, so Farid has to verify the point against the forum's applicable rule, which is FRE 408 in federal court or the state equivalent otherwise.